Blocking the Claude Office add-in on documents with one particular Purview sensitivity label requires a scoped rule. In `access_policies`, scoping comes from adding a `resource` to the statement, as here, where `<guid>` stands for the label's GUID:

```bash
access_policies='[{"effect":"deny","action":"addin.access","resource":{"type":"open_file","identifiers":[{"type":"mip_label_guid","equals":"<guid>"}]}}]'
```

Besides labels, the open document can be matched by its file path. Omitting `resource` makes the statement take effect everywhere, which matches the behavior of listing the feature in `disabled_features`.